# How to vet a new deployment target before enabling mid-conversation system messages

Mid-conversation system messages change Claude's system instructions partway through a conversation. Run these checks in order when adding a platform to an application that depends on them.

1. **Identify the API in use.** The Messages API takes a message with `role` `"system"` appended to `messages`. Managed Agents takes a `system.message` event, since an agent's own `system` field cannot change during a session.

2. **Confirm that the target lists that API.** On AWS, a Managed Agents application belongs on Claude Platform on AWS, which lists both APIs. Amazon Bedrock (bedrock-runtime) lists just the Messages API, by way of InvokeModel. Microsoft Foundry (hosted on Anthropic) likewise has a Messages API listing and none for Managed Agents.

3. **Match the exact model version.** Anthropic-hosted Foundry covers Claude Haiku 5.5, Claude Sonnet 5.5 and 5.6, Claude Opus 4.8, 5, 5.5 and 5.6, and versions 5, 5.1 and 5.2 of both Claude Fable and Claude Mythos. Claude Models on Google Cloud (Google managed) has the same thirteen. A family name is not enough to go on: bedrock-runtime lists twelve of them and omits Claude Mythos 5, although Claude Mythos 5.1 and 5.2 are present.

4. **Check the call route.** If the target is bedrock-runtime, verify that the client uses InvokeModel and not Converse.

5. **Record the data handling.** The feature is part of the shape of a Messages API request. It follows the standard inference path, with no server-side storage after the response. It is eligible for zero data retention, subject to restrictions on the models designated as Covered Models. Its HIPAA status is eligible too. The applicable endpoint is `/v1/messages` with `role: "system"` messages.